# Design note: hostname, address and sign-in for Claude apps gateway on Google Cloud

Claude apps gateway signs Claude Code users in through an identity provider (IdP) before forwarding their model requests. On Google Cloud, sign-in depends on two values that are worth fixing early: the gateway's external hostname and the IP address of its front end.

**The hostname.** It appears in `listen.public_url` in `gateway.yaml`, the external `https://` origin that any non-loopback bind must declare. This field is the only input for the `redirect_uri` sent to the IdP and for the gateway's discovery document. `X-Forwarded-*` headers play no part in either. The hostname also appears on the IdP side. Google Workspace needs an OAuth 2.0 web-application client with redirect URI `https://<gateway-host>/oauth/callback`. For `public_url: https://claude-gateway.internal.example.com`, the URI to register is `https://claude-gateway.internal.example.com/oauth/callback`.

**The address.** When a load balancer or an Ingress fronts the gateway, reserve an internal IP address and create the front end with it. That address then goes in `listen.trusted_proxies` next to the front end's source ranges. For a GKE Ingress of class `gce-internal`, the entries are the proxy-only subnet's CIDR and the Ingress's IP address.

**Why the proxy list affects sign-in.** Per-IP sign-in rate limits and audit events use the developer's IP. The gateway finds it by walking the `X-Forwarded-For` chain past trusted hops, and it honors that header only if the TCP peer is listed in `trusted_proxies`.

**Changing providers.** Google Workspace is the IdP in Anthropic's Google Cloud example, not a requirement. Any provider compliant with OpenID Connect (OIDC) works, and switching means editing only the `oidc` block.